Pods in the `prod` namespace power a hotel group's review-reply drafter on Google Kubernetes Engine (GKE). The platform engineer has created a Google service account for calling the Claude API, but the pods run under a Kubernetes service account and nothing links the two yet.

Workload Identity Federation (WIF) exchanges a Google-signed identity token for a short-lived Claude API access token. To get such a token on GKE, she first enables GKE Workload Identity on the cluster. She then binds the two accounts with the `iam.gke.io/gcp-service-account` annotation on the Kubernetes `ServiceAccount` object:

```yaml
apiVersion: v1
kind: ServiceAccount
metadata:
  name: inference-worker
  namespace: prod
  annotations:
    iam.gke.io/gcp-service-account: inference-worker@my-project.iam.gserviceaccount.com
```

The annotation's value is the Google service account's address. Once the binding exists, the GKE metadata server returns a token issued by `https://accounts.google.com`.